Tomás already set `diffAdded` and `diffRemoved` in his Claude Code custom theme, and normal code changes look the way he wants. When he turns down a proposed edit, however, the faded version left on screen still uses colors he never chose.

That faded view has its own pair of tokens. After you reject an edit, Claude Code shows a dimmed diff. The `diffAddedDimmed` token sets the background of its added lines, and `diffRemovedDimmed` sets the background of its removed lines. Tokens not listed in `overrides` fall through to the base preset, which explains the colors he saw. He adds the two entries to his JSON file in `~/.claude/themes/`:

```json
{
  "name": "Muted",
  "base": "dark",
  "overrides": {
    "diffAdded": "#14532d",
    "diffRemoved": "#7f1d1d",
    "diffAddedDimmed": "#0f2a1c",
    "diffRemovedDimmed": "#3b1515"
  }
}
```

Claude Code reloads changed theme files, so no restart is needed.